**Q: How does Anthropic suggest financial advisors use Claude ahead of client meetings?**

Anthropic's guide "The AI Investment Firm" describes a brief on each household, prepared before the meeting. The brief draws on three inputs: the holdings, the financial plan and the CRM, the firm's customer relationship management system. The guide names this as the process distinctive to wealth management firms and financial advisors. Its recommended starting points with Claude for these firms are client review prep, portfolio reporting, meeting notes and follow-ups, which cover work before a client meeting as well as the notes and follow-ups that come out of it.